**When I allow the Claude Console app in Google Admin, what happens if I change nothing at the Scope step? Context: Claude Models on Google Cloud (Anthropic managed).**

Leaving the top organizational unit selected covers everyone. The alternative is to cover the people who hold `roles/claude.admin`, which is the only predefined IAM role that lets a person open the Claude Console. For that narrower choice:

1. Click **Select org units**.
2. Click **Include organizations**.
3. Select the checkbox of every organizational unit those people are in.
4. Click **Select**.

Whichever you choose, click **Continue** to move on to **Access to Google data**. The administrator doing this needs the **Service Settings** privilege.